A web scraper that Marisol runs inside a VM sends a huge pile of headers to one site. Those calls come back as 400, and her approval process never logs them. Her traffic goes through srt-proxy, the standalone HTTP proxy of Anthropic's Sandbox Runtime (srt), which asks a separate process, the decider, about each request. The proxy never sends the decider a request it could not read, so oversized requests get 400 with `X-Deny-Reason: bad_request` and the decider is not asked. The limits, counted in UTF-8 bytes, are:

- 190 header values, with Host apart and a name with no value counting as one;
- 64 KiB of header names and values;
- 8 KiB each for `host`, `hostHeader`, `sni` and `path`;
- 1 MiB for the whole `req` frame, the message that describes the request.

Marisol needs to bring her scraper's requests under all four.